Controls meant only for a meeting's host stay disabled in a macOS Zoom Meeting SDK app until privileges have been verified. Running the start with the host token (the `ZAK` supplied by the backend) is an earlier, separate step, and verification still precedes enabling those controls. The wording is "Host-only controls enabled after privilege verification," and it is step three of the start (host) flow in the macOS Join/Start Pattern, from the Zoom plugin in anthropics/knowledge-work-plugins.